The containers started cleanly, so an engineer at a veterinary clinic chain figures that the software linking claude.ai to the appointment-booking MCP server must be authentic. Surely Docker would have refused anything else?

Docker would not have, because it never checked. The engineer is deploying the stack for an MCP tunnel in Claude Enterprise, and Anthropic's release workflow signs three parts of each release: the Helm chart, the `tunnel-gateway` image (the proxy), and the `tunnel-client` image. Docker doesn't check these signatures, and neither do Helm or Argo CD, so switching deployment tools would change nothing.

The check falls to the engineer. With cosign 3 or later, they run `cosign verify` for the signature and `cosign verify-attestation --type slsaprovenance1` for the provenance of each of the three artifacts. That check comes before the first install and again before every upgrade.